**Can I send my Idira SWA JWT straight to the Claude API as the credential? This is a bare-metal batch server, if that matters.**

There is an exchange step in between. Idira Secure Workload Access (SWA) issues your workload a JWT-SVID, a short-lived JWT that carries its SPIFFE ID. The workload trades that JWT-SVID for an Anthropic access token through Workload Identity Federation (WIF), and that exchange is how it gets to call the Claude API.

Bare metal is fine. The flow works anywhere the SWA Agent runs, which covers bare-metal hosts, virtual machines and Kubernetes pods. The requirement for your batch server is that the SWA Agent is running on it.